Three kinds of authentication configuration are available for a vault credential in the Anthropic Terraform provider: an environment variable secret (`environment_variable`), an OAuth token for an MCP server (`mcp_oauth`), and a static bearer token (`static_bearer`). Each is an optional nested attribute. All three live inside the required `auth` attribute of the `anthropic_beta_vault_credential` resource, as in this sketch of the first kind with placeholder values:

```terraform
auth = {
  environment_variable = {
    secret_name             = "EXAMPLE_SECRET"
    secret_value_wo         = "example-secret-value"
    secret_value_wo_version = 1
  }
}
```